**Persistent, graph-based memory over MCP**

For memory that persists and is organized as a knowledge graph, the Model Context Protocol (MCP) offers an official reference server, and that server is named Memory. MCP servers are what let Large Language Models (LLMs) securely reach tools and data sources. This one is part of the current reference set and can be read at `src/memory` in the GitHub repository `modelcontextprotocol/servers`.